SEP-1577 (Sampling With Tools, created 2025-09-30) described an out-of-scope follow-up in which Model Context Protocol (MCP) servers could list and call tools exposed by clients. A client could then forward other servers' tools, maybe with namespacing, and the server could call them in its tool loop. The client and server roles would lose weight in favor of a more peer-to-peer relationship, where a client could even ask a server for sampling (model output). The protocol layer would be symmetric, while the transport layer would stay directional; with HTTP, the direction of POST requests would still matter.